**Q: Checking my Zoom RTMS error handling: a non-zero `reason` in `onJoinConfirm` means the join failed, right? And what should happen on leave?**

Right. The error-handling pattern in the Zoom plugin's RTMS SDK quickstart, written for the `@zoom/rtms` client, treats any `reason` other than 0 in `client.onJoinConfirm` as a failed join. In `client.onLeave`, it cleans up by deleting the stream's client from the `clients` map, which is keyed by stream ID.

```javascript
client.onJoinConfirm((reason) => {
  if (reason !== 0) {
    console.error(`Join failed with reason: ${reason}`);
  }
});

client.onLeave((reason) => {
  console.log(`Left meeting with reason: ${reason}`);
  clients.delete(streamId);
});
```

Reconnecting is optional. After an unexpected disconnect, the example waits 2000 ms with `setTimeout(() => reconnect(), 2000)`. It marks the reason value for an unexpected disconnect only with a placeholder comment, so you have to fill in that comparison.